**Design note: keeping a budget-based tool assistant running until migration**

**Context.** Our assistant calls Claude Sonnet 4.6 (`claude-sonnet-4-6`) on the Messages API and uses tools. It was written with extended thinking, the special case of thinking for earlier models: each request sends `thinking.type: "enabled"` with `budget_tokens`, and Claude thinks against that budget ahead of its answer.

**Decision.** We keep the budget code for now. Maintaining existing code until it can be migrated is one of two valid uses of extended thinking. The other is getting thinking from a model that rejects adaptive thinking. New features that fit neither case use adaptive thinking, with effort as the control for depth and cost.

**Constraints while the budget stays.**

- We cannot force tool calls, since a forced call returns an error when extended thinking is on.
- Thinking between tool calls is available only with a beta, so we do not assume it by default.
- Thinking blocks, summaries, signatures and billing follow the rules for all thinking on Claude Platform, so we need no separate handling of them for this mode.

**Option considered: Managed Agents.** Our budget setting would not carry over. A developer can set a thinking budget only on the Messages API, and a Managed Agents version would set effort on the agent's model.

**Migration plan.** For each request, we remove `budget_tokens`, switch the type to `"adaptive"`, and pick an effort level.